**Q: What triggers `anthropic-workspace-id header must be a valid workspace ID.` from the Claude API? The header is definitely being sent.**

A: The header arrived, but its value isn't a valid workspace ID. In that case the Claude API returns a 400 `invalid_request_error` carrying exactly that message. Log the value your code sends and compare it with the real ID, which looks like `wrkspc_01AbCdEfGhJkLmNpQrStUvWx`. You can copy the correct one from the **ID** column of the Workspaces page in the Claude Console (`platform.claude.com/settings/workspaces`).

Don't confuse it with two nearby errors. A missing header on an organization-scoped key is also a 400, but its message says the key is not scoped to a workspace. A workspace that the key can't reach produces a 404 `not_found_error`.